**Q: A colleague told me a median row alone won't satisfy the initiating-coverage skill's comps table. True?**

Your colleague is correct. The Task 3 valuation workflow of the initiating-coverage skill, in Anthropic's financial-services repository, makes a full statistical summary mandatory in the comparable companies table and marks the requirement CRITICAL. Each column needs five statistics: maximum, 75th percentile, median, 25th percentile and minimum. In the workflow's illustrative table, the EV/EBITDA NTM column (enterprise value over Next Twelve Months EBITDA) shows a maximum of 15.2x, a 75th percentile of 14.1x, a median of 13.8x, a 25th percentile of 12.5x and a minimum of 11.2x.